**Limits of `throttled` and `retryAfterMs`**

`throttled` and `retryAfterMs`, two fields of the `deliveryStatus` object in a webhook refresh response, are advisory under the Model Context Protocol Events extension (SEP-3415, created 2026-10-05, Final). A server with no rate limit on outbound deliveries never sends them. They describe delay only. When protective throttling goes further and skips events outright, the server reports a gap, either by POSTing a `gap` control envelope to the callback URL or by setting `truncated: true`, and does not use these two fields for that purpose.